**What should I clear from my shell before using `ant` with Google Cloud?**

*I've used the `ant` CLI with the regular Claude API for a while, so my environment has leftovers. Do they matter for Claude Models on Google Cloud (Anthropic managed)?*

They do. The CLI can use a leftover credential instead of your Google Cloud settings, or it can stop with an error. Make sure none of these is set:

* An API key
* An authentication token
* A configuration profile named by `--profile` or `ANTHROPIC_PROFILE`
* Any of Anthropic's federation variables

These shell commands clear the profile variable and all five federation variables:

```bash
unset ANTHROPIC_PROFILE
unset ANTHROPIC_FEDERATION_RULE_ID ANTHROPIC_ORGANIZATION_ID \
  ANTHROPIC_SERVICE_ACCOUNT_ID ANTHROPIC_IDENTITY_TOKEN \
  ANTHROPIC_IDENTITY_TOKEN_FILE
```